Mei, a systems administrator, has a terminal open and five minutes before a meeting. She wants to see which network ranges her Claude organization allows without writing a program.

One curl command to the Get IP Allowlist endpoint of the Claude API is enough:

```bash
curl https://api.anthropic.com/v1/organizations/ip_allowlist \
    -H 'anthropic-version: 2026-10-21' \
    -H 'anthropic-beta: admin-ip-allowlist-2026-10-22' \
    -H "Authorization: Bearer $ANTHROPIC_API_KEY"
```

The `anthropic-version` header is optional, so Mei could drop that line. The `anthropic-beta` header is required because the IP Allowlist API is in beta, and a request without it returns `404`. Her `ANTHROPIC_API_KEY` variable must hold an accepted credential, such as an Admin API key in a Claude Console organization, or an organization-level Admin API key with the `read:ip_allowlist` scope in a Claude Enterprise organization. The response lists the ranges and whether they are enforced.